**Three quick messages, one answer**

Users of Tomás's coding chat tend to fire off bursts: "fix the test", "also rename the helper", "and update the README". His app, written with the TypeScript Agent SDK, gives each message a `uuid`. After a burst, only the third bubble is marked as answered, and the first two spin forever.

Turn merging explains it. A turn started by a regular message, meaning one without `isSynthetic: true`, answers that message for its whole run. When several messages are sent close together, though, Claude Code can merge them into a single turn, and `user_message_uuid` then holds only the last message's `uuid`.

Tomás should switch to `user_message_uuids`, available from Agent SDK v0.3.259. It lists the messages of his that the turn answered, so he can look for each bubble's `uuid` anywhere in that list and clear all three spinners.